**If I move a tool from fake data to a real backend, don't I have to tell the model that the data now comes from an API?**

No. In the Claude Agent SDK, a function decorated with `@tool` has a fixed contract made of its name, its description and its input schema. The model doesn't know or care whether the code behind that contract reads a JSON file or calls a service over HTTP. To connect a mock tool from the Agent SDK workshop (`anthropics/agent-sdk-workshop`, in Python) to a real service, replace the function body and keep the signature. With the same name, description and schema, the agent's behavior doesn't change. Only the data source does.